Veterinary clinics use a discharge-note drafter built on Claude Sonnet 4.5. The web version calls the Claude API, while a partner's edition runs through Claude in Microsoft Foundry. Having heard that the model is on its way out, the developer wants one successor that both editions can reach.

Claude Sonnet 5.5 fits. It launched on September 28, 2026 with the model ID `claude-sonnet-5-5`, and it was available on five platforms:

- the Claude API
- Claude in Amazon Bedrock
- Claude Platform on AWS
- Claude Models on Google Cloud (Google managed)
- Claude in Microsoft Foundry

Two days later, on September 30, 2026, Anthropic deprecated Claude Sonnet 4.5 (`claude-sonnet-4-5-20250929`), scheduled its retirement on the Claude API for November 30, 2026, and recommended migrating to Claude Sonnet 5.5. Both editions of the drafter can therefore target the recommended model.